**Every OpenID Connect provider I've used signs with RS256, so I hardcoded that for Claude sign-in. Verification fails on every ID token. What did I miss?**

The default is different here. For signing in with Claude, a Beta Service, your app's ID tokens are signed with ES256 unless you switch the app to RS256 in the Claude Console. Either verify with ES256 or make that switch.

Don't fix it by accepting both algorithms permanently. The discovery document at `https://identity.anthropic.com/users/.well-known/openid-configuration` lists `ES256` and `RS256`, but your app uses one of them. Accept only the algorithm that your app is set to. The one exception is the period during a switch.